A procurement specialist comparing AI providers sees that each one says it watches for misuse, and he cannot tell the offers apart. Meir Amiel, Salesforce's President and Chief Trust and Infrastructure Officer, suggested looking at construction in an interview Anthropic published on December 18, 2026. "Safety monitoring matters, but how you build it matters just as much," he said.

Amiel listed five things security leaders should ask about such monitoring: what data is being analyzed, who can access it, what gets retained, what comes out of the review, and where those signals ultimately live. The specialist can turn these into five columns of a comparison sheet and request an answer from every provider. Amiel also stated the purpose behind the questions, saying the goal should be to strengthen safeguards without giving up the privacy and control enterprises expect.